**Matching a history-changing need to a beta**

An integration on a Claude model with preserved thinking loses reasoning, or fails requests, when it rewrites content already sent. Two betas offer append-only alternatives, subject to a platform availability check. If the need concerns tools (one learned mid-session, a changed definition under the same name, a connector listing its tools again), the Claude API beta is `inline-tools-2026-09-15`. If it concerns compacting in the background or keeping a tail of recent turns, the beta is on-demand compaction, `compact-2026-09-04`, with models and platforms named on the Compaction and preserved thinking page.